**A score that changes between two builds of the same round**

Consider a hill-climb round where the report shows one score early in the eval run and a different score once the run is over, with no code change in between. The early build happened while the runner was still adding results, so its row covered only the completed cases. In the claude-api skill's `/claude-api hillclimb` workflow, the fix is a matter of ordering: let the runner process exit, then start the report builder, whether that is `build-report.mjs` or `build-report-lite.mjs`.